Markdown and pretty-printed tool data both travel in the same string field when a hillclimb eval transcript is recorded. Text from the system prompt, the user or the assistant is written as markdown, while a tool's arguments or its result are pretty-printed. The label on each entry says which kind it is: `"system"`, `"user"`, `"assistant"`, `"tool_call"` or `"tool_result"`.

```json
{ "role": "assistant", "content": "**Answer:** 42" }
```

That pairing of `role` and `content` is a `Turn` in the hillclimb state schema (v2), and a rep's transcript (the record of one run of a case) is a list of them.